Ingrid, a research software engineer, works on a white terminal background. She wrote a small file in `~/.claude/themes/` to adjust a few Claude Code colors, yet everything she left untouched looks as though it was designed for a dark screen.

Her custom theme file omits the `base` field, which names the built-in preset that the theme starts from. Without it, Claude Code uses `dark`, and every color token that she did not override comes from that preset. The field accepts six values: `dark`, `light`, `dark-daltonized`, `light-daltonized`, `dark-ansi`, and `light-ansi`.

Adding one line gives her theme a light starting point:

```json
{
  "base": "light",
  "overrides": {
    "error": "#ff5555"
  }
}
```

Tokens absent from `overrides` now fall through to the `light` preset.